**Q: A user trying to get into Cowork sees "This account is not approved by your enterprise admin" in Claude Desktop. Do I need to approve them somewhere?**

The message is about which account they used. It means the member signed in to Claude Desktop with an account that isn't in the organization named by `forceLoginOrgUUID`, a key in the Claude Desktop policy on the managed computer.

Check the account the member signed in with, and whether it belongs to the organization that `forceLoginOrgUUID` names. This is separate from the message "Sign-in is blocked by this device’s configuration", which appears when Claude Desktop can't read the `forceLoginOrgUUID` value at all.